The UI Toolkit runbook of the partner-built Zoom plugin for Claude (anthropics/knowledge-work-plugins) has a step for deployment paths. In basePath or subpath deployments, where the app is served under a path prefix, it says to verify both the API route URLs and the asset paths. It also names a symptom to watch for: if an API returns HTML instead of JSON, re-check the route mapping or proxy.